An omitted `audience` on a Workload Identity Federation rule does not switch off audience checking for Idira Secure Workload Access (SWA) workloads. The rule goes on checking the JWT-SVID, the short-lived identity token that SWA issues, for `https://api.anthropic.com`. A `match` block such as the following one therefore still expects the Anthropic audience in tokens exchanged for Claude API access:

```json
"match": {
  "subject_prefix": "spiffe://prod.example.com/k8s-nodegroup/ns/my-namespace/sa/my-service-account"
}
```